Sometimes a teammate needs to tick off tasks or add information in a shared tracker while the tracker itself stays as it was built. In Claude, the role that allows this is contributor. It is assigned on a shared artifact, an item created from a Claude chat, and it differs from commenter, the role that added teammates receive by default. Sharing depends on the plan.